The SLSA security framework is what Anthropic points to for securing the build pipeline in its article "Preparing your security program for AI-accelerated offense." As Anthropic describes it, SLSA provides a graded path: its lower levels establish which commit produced which artifact, and its higher levels make the build itself verifiable. Anthropic recommends protecting the pipeline because an attacker who can inject code between commit and deployment does not need to find a vulnerability.